**What exactly gets hashed for a logged event?**

Anthropic and an independent verifier must hash identical bytes for an Access Transparency event, or an inclusion proof would never match. The beta transparency log, an append-only signed record read through the Compliance API, gets that agreement by fixing three things. The values come from the event as the Activity Feed serves it. The set of fields is fixed by a version, in which each field is required or optional. The serialization follows RFC 8785 (JSON Canonicalization Scheme). One schema-version byte placed ahead of that canonical JSON completes the unit, which is called a leaf entry.